Ten is the largest number of customer user profile IDs that can filter a lookup of registered buckets in the Claude Admin API. A platform running Enterprise Frontier Safeguards (EFS) with customer-held buckets passes IDs such as `uprof_011CZkZCu8hGbp5mYRQgUmz9` when it calls `GET /v1/organizations/external_storage`. The parameter that carries those IDs is `user_profile_ids[]`.